The Google Cloud project is the unit for separating team access in Claude Models on Google Cloud (Anthropic managed). IAM roles apply to all workspaces in a project, so a workspace per team doesn't keep teams apart, while a project per team does. Every project has an Anthropic organization of its own. Repeat the account setup steps in each one, starting at step 2, which enables `claude.googleapis.com` and `anthropic-managed-claude.cloudpartnerservices.goog`.